# Decision Guide: Can the Zoom Meeting SDK UI Change This?

Developers often want to hide or alter part of a meeting embedded with the Zoom Meeting SDK. The Meeting SDK reference in the partner-built Zoom plugin, part of Anthropic's knowledge-work-plugins repository, handles such requests by finding out what actually controls the behavior.

**If the request is to hide UI, the toolbar or meeting info on the web,** establish whether the app uses Client View or Component View, the SDK's two web integrations. A change may work in just one of them, or in neither.

**If the request is to hide the passcode, meeting info or invite URL,** sort out what official SDK flags and APIs support and what they don't. Where the real aim is to avoid leaking the passcode, the most reliable route is usually a combination:

- Choose meeting settings that reduce exposure.
- Keep the passcode out of your own UI.
- Don't log it client-side.
- Don't render invite UI if you control that surface, as in Component View.

**If the request is about captions,** whether enabling them or hiding them while the transcript still shows, separate what host or account policy controls from what the SDK UI controls. Some transcript and caption behaviors are server-side policy, and the SDK UI alone cannot fully suppress them.

**If the request is about the waiting room,** distinguish host or account meeting settings from SDK client behavior. A goal of auto-admitting people or controlling admission likely needs host controls, and sometimes the REST API, rather than SDK UI changes alone.